Employees at an architecture firm click **Request more usage** in claude.ai when they want a higher spending cap. A developer building the helpdesk's morning digest wants it to show who is still waiting for an answer.

Each click creates a spend limit increase request, which the Spend Limits API exposes to Claude Enterprise organizations. `GET /v1/organizations/spend_limit_increase_requests` lists them, most recent first. The `status[]` filter takes `pending`, `approved`, or `denied`, and `actor_ids[]` narrows the results to particular requesters. The digest needs the pending ones, fetched here with the Python SDK:

```python
client = anthropic.Anthropic()

increase_requests = client.beta.organization.spend_limits.increase_requests.list(
    status=["pending"], limit=50
)
for increase_request in increase_requests:
    print(f"{increase_request.id}: {increase_request.status}")
```

Listing requires an Enterprise Admin API key with the `read:spend_limits` scope.